**Giving a colleague higher limits for a busy quarter**

An accountant named Leila is heading into quarter close and expects to lean on Claude far more than usual. Omar, an Admin, knows that the company already owns an unassigned seat of the larger kind and wants to give it to her.

The company has a legacy seat-based Claude Enterprise plan with Standard and Premium seats, and members can be moved between the two within the existing allocation. Omar follows four steps:

1. Go to Organization settings > Members.
2. Find Leila.
3. Click the dropdown under Tier.
4. Select "Premium."

Moving from Standard to Premium gives Leila higher usage limits. After the close, Omar can repeat the steps and choose "Standard." He should warn her first, because a member moved from Premium to Standard has lower usage limits.